Rosa runs sales analysis for a furniture distributor. The company's figures are reachable through a Denodo Virtual DataPort database, and she would like to put questions about them to Claude on her desktop.

The Denodo MCP Connector is meant for this. It is an extension listed in the Claude marketplace, where its page carries an "Add to Claude" link. The connector links Claude Desktop to a Denodo Virtual DataPort database via MCP, and the listing describes the result as "AI-powered querying of Denodo Virtual DataPort databases."

The connection runs through a Denodo MCP Server. Rosa adds the extension to Claude Desktop, and it connects to that server, which must be running, accessible and at v9, build 20260317 or later. She authenticates with one of the three modes that the connector supports.